A public health analyst has eighteen studies on urban air quality interventions and a spreadsheet where she has been trying to color-code which authors side with which. The colors stopped meaning anything around row twelve.

Claude can map her literature review in the middle of a conversation. It reads the stack of papers and draws the argument structure inline, in the chat itself. The map has three parts: clusters, which group papers by the claim they make; tension lines, which mark where two camps disagree; and a panel for each cluster describing what that camp is missing.

She attaches the papers or a consolidated notes file, then asks Claude to map who agrees with whom and where the real disagreements are. The result is Claude's reading of the debate, so she tests it against her own sense of where each paper sits.